A bakery chain's menu system marks every item "description ready" the moment its bulk job with Claude finishes. On Monday, three pastries appeared on the in-store screens with blank text.

The code confused a finished job with successful requests. In the Message Batches API, used through the Anthropic C# SDK, a batch whose `ProcessingStatus` is `"ended"` can still contain individual requests that errored, were canceled or expired. The outcome of each request lives on its own result, in `item.Result`, and is checked there with the `TryPick...` methods:

```csharp
await foreach (var item in client.Messages.Batches.ResultsStreaming(batch.ID))
{
    if (item.Result.TryPickSucceeded(out var ok))
    {
        Console.WriteLine($"{item.CustomID}: ready");
    }
    else if (item.Result.TryPickErrored(out var failed))
    {
        Console.WriteLine($"{item.CustomID}: {failed.Error.Error.Type.Raw()}");
    }
}
```

`TryPickCanceled` and `TryPickExpired` detect the other two outcomes. The menu system should flag a pastry as ready only in the `TryPickSucceeded` branch, using `item.CustomID` to find the right one.